**What delays Claude Desktop's automatic relaunch**

An upload, an import or export, unsaved artifact work, or a foreground command in a Terminal tab can each hold back the automatic relaunch that follows a restart-requiring change from the organization's bootstrap server (its per-user configuration endpoint). In Claude Desktop 20.12914.0 or later the delay runs up to six hours, and a locked keychain on a Mac can add up to six more. Sleep time is excluded from the count, and the new settings stay pending throughout. Administrators who accept giving users no time to finish can remove these waits with a value of `0` for `relaunchEnforcementHours`.